# Troubleshooting the Anthropic Rust SDK: missing items, logs, headers and fields

These entries apply to Rust programs that call the Claude API with the Anthropic Rust SDK, currently in beta.

**A list call returns fewer items than exist.** List methods deliver results page by page, and you are reading only one page. Switch to `auto_pager()`, which walks through all items and fetches additional pages for you:

```rust
let mut models = client.models().list(ModelListParams::new()).auto_pager();
while let Some(model) = models.try_next().await? {
    println!("{}", model.id);
}
```

**No request logs appear.** Check two things. The SDK's logging goes through the `tracing` crate, so confirm that the program adds a subscriber such as `tracing_subscriber::fmt::init()`. Then confirm that it was launched with `RUST_LOG=anthropic=debug` in the environment.

**I need the HTTP status or a header of a call.** Chain `with_response()` before `.await`. The value you get back offers `status()` and `headers()`, and `into_body()` gives you the body:

```rust
let response = client.messages().create(params).with_response().await?;
println!("{} {:?}", response.status(), response.headers());
println!("{}", response.into_body().text());
```

**The API returns a field that the `Message` type lacks.** Add `serde_json` with `cargo add serde_json` and read the message as JSON, substituting the real name for `new_field`:

```rust
let message = client.messages().create(params).await?;
let fields = serde_json::to_value(&message)?;
println!("{}", fields["new_field"]);
```

**That lookup prints null.** Null is what the index returns if the response contains no field of that name, so check the spelling and whether this response includes the field at all.